Marco is a product analyst studying only the reporting features of four help-desk tools. Broad labels lump together a rival's early beta and another rival's usable but patchy release, and he needs to tell them apart.

The competitive-brief skill, from Anthropic's product-management plugin, has a detailed rating scale meant for deep-dive comparisons. It runs from 0 to 5:

- **5**: Best-in-class. Defines the standard others aspire to.
- **4**: Strong. Fully-featured and well-executed.
- **3**: Adequate. Meets basic needs without differentiation.
- **2**: Limited. Exists but with significant gaps.
- **1**: Minimal. Barely functional or in early beta.
- **0**: Absent. Not available.

On this scale the early beta earns a 1 and the patchy release a 2. For most comparisons the skill recommends its simpler four-level scale of Strong, Adequate, Weak and Absent; the six-level version suits a close study like Marco's.